**Can a Team or individual account call the Claude Tag API, or is it gated?**

It is gated to one kind of organization. Only Claude Enterprise organizations can use the Claude Tag API, so any other type of account has no access to it. The API is also still in beta, and its beta header is `experimental-claude-tag-2026-10-21`. Both conditions apply to the Bundle endpoints under `beta/organization/claude_tag/bundles`, which you use to read or change Claude Tag Bundles and their attachments to Slack channels and workspaces. Before writing integration code, confirm that your organization is on Claude Enterprise.